`Parameters` is the Amazon Redshift Data API field that carries SQL parameters as an array of `{"name": "x", "value": "..."}` objects, which the SQL references as `:x`. The redshift-api skill in Anthropic's claude-tag-plugins repository notes that names are case-sensitive and must match `[0-9a-zA-Z_]+`. Every value is a string, and Redshift casts it to the column's type. NULL cannot be passed this way, so the SQL needs a literal `NULL` instead.

```json
"Parameters": [
  {"name": "start", "value": "2024-01-01"},
  {"name": "limit", "value": "100"}
]
```